**Microsoft Foundry (hosted on Azure): adaptive thinking models**

Microsoft Foundry (hosted on Azure) supports adaptive thinking, in which Claude determines for every request whether to think and for how long. It is available through the Messages API for seven models:

- Claude Opus 5.5
- Claude Opus 5
- Claude Opus 4.8
- Claude Sonnet 5.6
- Claude Sonnet 5.5
- Claude Sonnet 5
- Claude Haiku 5.5